**If strict tool use on Claude is HIPAA eligible, why can't patient data go in the tool schema? It's all part of the same request, isn't it?**

Schema and messages travel in one request, but they are not handled the same way afterward. When a tool has `strict: true`, the Claude API compiles its `input_schema` into a grammar and caches the compiled schema separately from message content. That cache can last up to 24 hours since last use.

Those cached schemas do not receive the same protections for protected health information (PHI) that prompts and responses get. Anything patient-specific written into a schema would end up in storage that lacks those safeguards. That is why HIPAA eligibility for strict tool use comes with the requirement to keep PHI out of schema definitions and limit it to message content.